The `workflows.md` reference file belongs to the skill-creator skill, which is part of the financial-analysis plugin in Anthropic's anthropics/financial-services GitHub repository. Titled "Workflow Patterns", it describes two patterns for writing skills. The first is the sequential workflow, in which a complex task is broken into clear, ordered steps. The second is the conditional workflow, in which Claude is guided through decision points when a task has branching logic. Each pattern comes with a short Markdown example.